# True or false: short Claude model IDs

Each statement concerns model IDs on the Claude API. The verdict and reasoning follow it.

**1. `claude-opus-5` has only one number, so it stands for the whole Claude Opus 5 line and routes to its latest member.**

False. The ID is short because Claude Opus 5 is a major-version release, and such releases leave out the minor segment of `claude-{name}-{major}[-{minor}]`. Like every dateless ID from the Claude 4.6 generation onward, it is the canonical ID for one release and maps to a single, fixed snapshot.

**2. Claude Sonnet 5 and Claude Opus 4.8 use the same ID format, although their IDs have different numbers of segments.**

True. `claude-sonnet-5` omits the optional minor segment, and `claude-opus-4-8` includes it. `claude-opus-4-6`, `claude-opus-4-7` and `claude-sonnet-4-6` include it as well.

**3. To hold Claude Sonnet 4.6 steady, a developer must find a longer ID that ends in a date.**

False. `claude-sonnet-4-6` is already pinned. Snapshot dates appear in the IDs of models before the 4.6 generation, as in `claude-haiku-4-5-20251001`. Reading the dateless ID as an evergreen pointer to the latest or best-performing version is a common misconception.

**4. A small change in the observable behavior of Claude Sonnet 4.6 under `claude-sonnet-4-6` shows that its weights were replaced.**

False. Weights are fixed for a given ID. The systems that serve the model, called the serving infrastructure, can be updated, and now and then an update leads to minor behavioral differences. For an ID that was stable until then, an infrastructure update is the most likely explanation.